A maximum session duration or a cap on connection size is a problem for MCP tunnels in Claude Enterprise. If a forward proxy closes a connection on reaching such a limit, every call riding on that connection ends with it. The reason is that calls do not get separate connections; they share the WebSocket connection that `tunnel-client`, the tunnel client, opens to Anthropic's relay hostnames. Have both kinds of limit, time and size, left off for those connections.